**Q: Suppose attackers can't get a malicious prompt past our filters. Where do they go next?**

To the agent's configuration. Anthropic's "Zero Trust for AI agents" guide warns that attackers who cannot manipulate inputs directly target agent configurations instead. Configuration files control agent behavior, which makes them attractive targets. An attacker who gains file system access can modify them to disable security controls, grant excessive permissions, or alter agent instructions. The guide pairs two defenses against this. Integrity protections ensure that configurations remain trustworthy by detecting and preventing unauthorized changes. Recovery capabilities restore known-good states when attacks succeed.